**Q: Our team has a pile of AWS CloudFormation templates and we're moving to Pulumi. A coworker told me the Pulumi plugin for Claude has a skill just for that. Is she right?**

She is right. The Pulumi plugin in the Claude plugin marketplace includes a skill named `cloudformation-to-pulumi`. According to the plugin's listing, it converts, migrates or imports AWS CloudFormation stacks or templates into Pulumi programs, so its input can be a stack as well as a template. The listing says to load the skill whenever a user wants to move from CloudFormation to Pulumi or to convert a CFN template, where CFN is short for CloudFormation. A team migrating its CloudFormation templates fits that description directly.